Better translations, fewer miscommunications and often stronger drafts are quality gains that customers reported from a Claude-based patent assistant, in addition to efficiency gains. The reason given is that the assistant draws on a much richer body of context. That assistant belongs to Solve Intelligence, which builds AI for patent work, and the customer reports appear in Anthropic's case study about the company.